# Handover notes: the Java API and Ruby scripts that call Claude on Amazon Bedrock

You are inheriting two codebases. Each sends Messages API requests to Claude Sonnet 5 through Amazon Bedrock's `bedrock-mantle` endpoint.

**Java API.** The client class is the regular one. What ties it to Bedrock is the backend, imported from `com.anthropic.bedrock.backends`:

```java
AnthropicClient client = AnthropicOkHttpClient.builder()
    .backend(BedrockMantleBackend.fromEnv())
    .build();

Message message = client.messages().create(
    MessageCreateParams.builder()
        .model("anthropic.claude-sonnet-5")
        .maxTokens(1024)
        .addUserMessage("Summarize today's builds.")
        .build()
);

message.content().stream()
    .filter(ContentBlock::isText)
    .findFirst()
    .ifPresent(block -> IO.println(block.asText().text()));
```

No region appears in this code. The Java SDK consults the environment only through `fromEnv()`, which follows the default AWS Region provider chain.

**Ruby scripts.** Ruby has a separate class and receives the region as a keyword argument:

```ruby
require "anthropic"

client = Anthropic::BedrockMantleClient.new(aws_region: "us-east-1")

message = client.messages.create(
  model: "anthropic.claude-sonnet-5",
  max_tokens: 1024,
  messages: [{role: "user", content: "Summarize today's builds."}]
)

text_block = message.content.grep(Anthropic::Models::TextBlock).first
puts text_block.text if text_block
```

`grep` selects the content entries of class `Anthropic::Models::TextBlock`, and the trailing `if` covers a reply that has none. Java's `ifPresent` plays the same role.

**Tooling.** With Claude in Amazon Bedrock, run the most recent Claude Code version; `claude update` installs it. When the time comes to adopt a newer model, open either repository in Claude Code and let it rewrite the calls:

```text
/claude-api migrate this project to the latest Claude Opus model
```